**Jumping a PDF viewer to the cited spot**

*I'd like a click on a citation to open our PDF viewer at the right place. Does Claude give me character offsets into the PDF?*

For PDFs, the Claude API's citations feature reports a page number range instead. Pages are 1-indexed, so page 1 is the first page, and the end page number is exclusive: a range from 3 to 4 means page 3 only.

Behind the scenes, the API extracts the PDF's text and chunks it into sentences, and Claude cites from that text. Images in the PDF cannot be cited, so a diagram or photo will never be the target of a citation. Character index ranges belong to plain text documents.